Rendering a cloud Claude conversation as a printable document, a publisher's tooling developer has assumed one string per message. She also has no plan for a message whose body cannot be delivered.

In a remote session transcript from the Compliance API, which serves Claude Enterprise organizations, each message has an `id`, a `role` of `user` or `assistant`, a `created_at`, and a `content` array. The array holds blocks of three types: `text`, `tool_use`, and `tool_result`. The renderer should loop over the blocks and handle each type.

```json
{
  "id": "csev_01BcDeFgHjKmNpQrStUvWxY4",
  "role": "assistant",
  "created_at": "2026-07-01T17:04:06Z",
  "content": [
    {
      "type": "text",
      "text": "I'll start by reading the spreadsheet...",
      "truncated": false
    }
  ],
  "sent_by_user_id": null,
  "content_unavailable": false
}
```

When the content cannot be returned at all, for example because it exceeds size bounds, `content_unavailable` is `true`. The document can print a placeholder at that position.